An eval with 20 cases run at 2 reps (repeat runs per case) produces 40 result objects for each version of a Claude-powered app tried in a hill-climbing loop. The baseline and every later round store their output the same way. The 40 JSON objects go into `results.jsonl`, a header describing the variant goes into `summary.json`, and transcripts go into a `traces/` folder. These three outputs exist in `baseline/`, `v1/`, `v2/` and each directory after them.